Cue notes for a theater production change nightly, and the whole crew edits them. The stage manager's assistant, on the Claude API, got the first version in its opening message and has reasoned about the show ever since. The developer wants fresh notes without losing that reasoning.

The approach is to send the opening message and `system` exactly as last sent, and to append each revision as a `tool_use` / `tool_result` pair. This keeps the thinking produced since those two last changed. If they changed earlier in the conversation, the request also carries `prefix_mismatch_behavior: "drop_block"`, which needs `adaptive` thinking.

There is a cost: the old notes remain where Claude reads them as an instruction. The approach is also ruled out when the old text holds a secret, injected text, or personal data that must be deleted; such text has to be removed.